**Q: Hi all, our team uses Claude Models on Google Cloud (Anthropic managed), and I can't work out the URL or the auth for looking up one work item in a self-hosted environment. Any pointers?**

For the beta Get Work Item endpoint on that platform, the project and workspace go in the URL, and you authenticate with a Google Cloud access token instead of a Claude API key:

```bash
curl https://claude.googleapis.com/v1/projects/$ANTHROPIC_GOOGLE_CLOUD_PROJECT/locations/global/workspaces/$ANTHROPIC_GOOGLE_CLOUD_WORKSPACE_ID/invoke/v1/environments/$ENVIRONMENT_ID/work/$WORK_ID \
    -H 'anthropic-version: 2026-10-21' \
    -H 'anthropic-beta: managed-agents-2026-04-01' \
    -H "Authorization: Bearer $(gcloud auth application-default print-access-token)"
```

The usual path, `/v1/environments/$ENVIRONMENT_ID/work/$WORK_ID`, follows `/invoke`, and the location segment is `global`. The bearer token comes from `gcloud auth application-default print-access-token`. You get back the work item, which represents a unit of work in the self-hosted environment.